**My key works for Safety Cases, so can it open the flagged message too?** *Claude Compliance API, using a Console Admin API key.*

It can't, because the two operations take different credentials. The Safety Case endpoints accept some Compliance Access Keys and Console Admin API keys, which explains why your calls there succeed. To read a flagged message, you use an access token instead of a key.

Note the word "some": holding one of those key types is no guarantee that the Safety Case endpoints will accept it. Organizations on Claude Platform on AWS or Claude Models on Google Cloud (Anthropic managed) don't create these keys at all, and they call the Safety Cases API with their platform's credentials and base URL.